Turning know-how into something Claude can reuse is the purpose of one of Anthropic's features for building specialized agents. Someone who has expertise, procedures or best practices, whether their own or their organization's, writes them into files and folders. Anthropic says that Claude can apply the resulting capabilities automatically. The feature is called Agent Skills, and Anthropic introduced it as a new way to build specialized agents.